The hookify plugin's writing-hookify-rules skill (anthropics/claude-plugins-official) illustrates regex patterns for rules with five examples and the text each one matches:

```
rm\s+-rf         Matches: rm -rf, rm  -rf
console\.log\(   Matches: console.log(
(eval|exec)\(    Matches: eval( or exec(
chmod\s+777      Matches: chmod 777, chmod  777
API_KEY\s*=      Matches: API_KEY=, API_KEY =
```

In the first and fourth lines, `\s+` requires at least one whitespace character and accepts more. In the last line, `\s*` lets the space before the equals sign be absent entirely.